**Fast finish right after the "still running" notice**

A job expected to take minutes completes two seconds after you sent Claude its `status: "running"` result, and the Claude Messages API hasn't responded yet. Store the outcome for now. Once the response arrives, your following message can carry it. Stacking an extra `user` message behind the previous one won't work, as the API combines the two and leaves both results for one call with nothing from Claude in between. The async tools rule behind this: every late result needs a response from Claude after that call's previous result.